Following changes to Zoom users through webhooks means subscribing to a set of five events. An added user produces `user.created`, a change to someone's details produces `user.updated`, and a removal produces `user.deleted`. Activation and deactivation have separate events, `user.activated` and `user.deactivated`. The partner-built Zoom plugin in Anthropic's knowledge-work-plugins repository lists all five under User Events in the subscriptions reference of its webhooks skill.